A developer who wants an answer with no up-front thinking from the Claude API has to match the request to the model and keep effort at `high` or below. With Claude Opus 5 or Claude Haiku 5.5, the setting to send is `thinking: {"type": "disabled"}`. Claude Sonnet 5.5 is different: it expects `thinking: {"type": "between_tools"}` instead. The effort ceiling is shared by all three, so none of them runs with thinking off at a level above `high`, such as `xhigh` or `max`.